`~~competitive intelligence` is one of the connector placeholders in Anthropic's product-management plugin, standing for the competitive intelligence tool a user connects. The plugin, published in the anthropics/knowledge-work-plugins repository, includes a Similarweb MCP server for this category. Its CONNECTORS.md lists Crayon and Klue as the other options.